Tokens that live for five minutes get about three and a half minutes of use from a self-hosted Claude Managed Agents server at default settings. With the `oauth_exchange` supplier for a model gateway, the server retires a cached token `90s` ahead of its expiry, and the next model call prompts it to get another. That lead time is `inference.credentials.renew_before`, or `CMA_INFERENCE__CREDENTIALS__RENEW_BEFORE` as an environment variable. Raising it to `600s` for those same five-minute tokens would get all of them refused, since the server rejects any token valid for less than the setting. Keep it under the token lifetime.